The sampling parameters `temperature`, `top_p`, and `top_k` left the Messages API in Claude API version `2026-10-21`. They are not silently ignored under that version. A request carrying this header:

```
anthropic-version: 2026-10-21
```

gets a 400 error if its body includes any one of the three. The rejection applies on every model, so there is no Claude model for which they remain accepted under `2026-10-21`.